**We left a couple of P0 business rules as "Not sure" in the code-modernization plugin's review. I believe that blocks the build until we sort them out?**

Yes, for P0 rules. In this Claude Code plugin, rules that `modernize-review` records as wrong or needing discussion are not settled. The `brief` step lists them as open questions and never builds a Behavior Contract on them. The `transform` and `reimagine` steps stop on a P0 rule that is still under discussion, which is the state a **Not sure** answer records (verdict `discuss`). Those two steps also will not pin a rule marked wrong as the oracle, the reference for expected behavior. The review command tells Claude to explain these consequences to you in three lines.